An open-source volunteer has added a new library to one module of Anthropic's Java client and is preparing his pull request. He knows the repository records exact dependency information in files somewhere, and asks how to bring them up to date and whether they belong in his commit.

In the anthropics/anthropic-sdk-java repository, each module pins its resolved dependency graph to a checked-in `gradle.lockfile`. Locking runs in strict mode, so the build fails when a configuration is resolved without matching lock state. After changing dependencies, he regenerates the lockfiles with one script:

```sh
$ ./scripts/lock
```

They do belong in the commit. CONTRIBUTING.md says to commit the updated `gradle.lockfile`s alongside the dependency change, so he includes the regenerated files together with the edit that added the library.